**A 400 error and a cold cache after a tool description changed**

When a multi-turn Claude API request that includes earlier thinking blocks fails with a 400, check whether a tool's entry was modified since those blocks were produced. Claude Mythos 5.2, Claude Fable 5.2, Claude Sonnet 5.6 and Claude Opus 5.6 reject the invalidated thinking blocks regardless of account, and the same may happen on further models that run the check. A second symptom is that the prompt cache has started over. Both results come from one action: editing an entry in the `tools[]` parameter after the conversation began.